**Why does this snippet stop at an open parenthesis? It looks like a typo.**

```python
import anthropic

message = anthropic.Anthropic().messages.create(
    model="claude-opus-4-5-20251101",
    max_tokens=1,
    messages=[
        {
            "role": "user",
            "content": "What is Latin for ant? (A) Apoidea, (B) Rhopalocera, (C) Formicidae",
        },
        {"role": "assistant", "content": "The answer is ("},
    ],
)
print(message)
```

It's deliberate. The final `assistant` message is a prefill, text that Claude continues. Ending it right before the letter makes Claude Opus 4.5 write the letter first, and the response's `text` is `C`. Since the answer is one letter, `max_tokens` is `1`; a longer answer needs a higher value.

Two cautions apply to this Python Messages API pattern. Claude Opus 4.5 is deprecated on Anthropic-operated platforms, and only Claude 4.5 and earlier models accept a prefill.